A newly hired policy writer has used Claude at home for a while. On her first day she enters her personal login at the agency's Claude for Government sign-in and cannot get in. That evening she tries her new work account at `claude.ai`, and that fails too.

Neither account is broken. Personal Claude accounts use `claude.ai`, which is a separate host from the Claude for Government service. The separation runs in both directions: a personal account cannot sign in to Claude for Government, and a Claude for Government account cannot sign in to `claude.ai`.

For agency work she signs in to Claude for Government with the account that belongs to her agency's tenant. Her personal account stays usable at `claude.ai` only.